**Who decides the `aud` in a SPIFFE token, and what do I type into the audience box on my Anthropic rule?**

The caller decides. The SPIFFE Workload API requires whoever fetches a JWT-SVID (SPIFFE's signed JWT) to supply the audience at fetch time, whether that is spiffe-helper or your own Workload API call. On the Claude API federation rule, always set `audience`, and make it the same value that the workload requests. Anthropic's examples use `https://api.anthropic.com` on both sides.

The rule side:

```json
"audience": "https://api.anthropic.com"
```

The fetch side, in Python with py-spiffe:

```python
from spiffe import JwtSource

svid = JwtSource().fetch_svid(audience={"https://api.anthropic.com"})
```

With matching values in place, Anthropic rejects SVIDs that were issued for other relying parties.